**Can Claude Cowork actually write my month-end variance commentary, or does it just crunch numbers?**

It writes the commentary. Given a finance team's actuals, Claude Cowork drafts the variance narrative: it compares the month with the prior period and with budget, then explains what moved and why in prose. You supply the files in a working folder, typically the current actuals, the prior period's actuals, the budget and the chart of accounts, and Cowork writes the draft back to that folder for you to audit. Claude Academy covers this Finance workflow as the use case "Explain a variance" and lists it at about 10 minutes.